Amara is the on-call reliability engineer for a .NET support chatbot that uses Claude on Amazon Bedrock. The developers wrapped every model call in stopwatch code and log lines, and she would rather see those calls next to everything else in her trace viewer.

The Anthropic C# SDK's Anthropic.Bedrock package added native support for OpenTelemetry tracing in version 0.14.0, released on 2026-10-14. The SDK produces spans, the timed records that make up a trace. To get them, Amara adds this source to the application's tracer provider:

```
com.anthropic.sdk.csharp*
```

The name includes the trailing asterisk. With Anthropic.Bedrock at 0.14.0 or newer and that source registered, the SDK's spans reach her tracer provider. The tracing can be disabled by initializing the client with `OpenTelemetry = false` or by setting `ANTHROPIC_OPEN_TELEMETRY=false`.